**Q: Which subjects drop off under the new bar format?**

Four of them, according to the `bar-prep-questions` skill in the Law Student plugin of Anthropic's claude-for-legal repository. For jurisdictions giving the NextGen Bar Exam, which it describes as rolling out starting July 2026, the skill says these are no longer standalone tested subjects:

- Trusts & Estates
- Family Law
- Conflict of Laws
- Secured Transactions

NextGen uses an integrated foundational concepts format, and the skill notes that some underlying concepts from those subjects may still appear inside integrated questions. Because only some jurisdictions have moved to NextGen, the skill tells students to verify their exam format and subject list against the current outline from the NCBE, which developed the exam.